# Troubleshooting: an Update Agent request does not go through

**Applies to:** `POST /v1/agents/{agent_id}` in Claude Managed Agents (beta, header `anthropic-beta: managed-agents-2026-04-01`).

**You added an MCP server and it was rejected.** MCP (Model Context Protocol) servers are listed in `mcp_servers`. Each one has to be referenced by an `mcp_toolset` entry in the agent's resulting `tools`, meaning the tools the agent has once the update is applied. A server that no toolset points to is rejected. Add the matching `mcp_toolset`, and remember that `tools` is a full replacement: the array must also repeat every agent toolset, MCP toolset and custom tool configuration that you want to keep.

**The server list breaks a limit.** An agent can have no more than 20 MCP servers, and no two may share a name. Since `mcp_servers` replaces the previous list, count the entries in the array you are sending.

**The tool count is too high.** The ceiling is 256 tools, totalled across all toolsets and not per toolset.

**The `version` is stale or invalid.** If the body includes `version`, it must equal the server's current version of the agent, or the request fails. Take the number from a fresh retrieve response, or from the create response for a new agent. Values below 1 are not valid. Dropping the parameter skips the check, but the update then applies unconditionally and can overwrite a concurrent change.

**The `name` is empty or too long.** The human-readable name must be non-empty, is limited to a length of 256, and cannot be cleared. To leave it alone, omit the field.